**Maia's development in stages**

Maia is the Claude-powered AI assistant from Matillion, a data integration platform company. Anthropic's case study gives the following stages, without naming the Claude versions involved.

**Starting assumption.** Matillion has a proprietary, YAML-based format called the Data Pipeline Language (DPL), designed to be human-readable. The company initially assumed that LLMs could not understand a language with no public training data.

**The finding that began the project.** DPL turned out to be machine-readable too. Matillion found that Claude understood it immediately, with no training, and generated valid pipeline definitions consistently.

**Model selection, 18 months.** Matillion tested models from multiple providers over this period before choosing Claude. Understanding proprietary domain-specific languages was one of three capabilities measured, alongside multi-step reasoning for complex data operations and reliable tool-calling decisions. Matillion's results had Claude consistently ahead of the other models on all metrics.

**Product evolution, two years.** Maia grew from simple auto-documentation to full agentic capabilities. At the time of the case study it could reach almost the complete functionality of the Data Productivity Cloud through tool calls.

**Planned next.** Matillion intended to extend Maia to draw semantic information from data catalogs, existing pipelines and documentation, giving it expertise in each customer's data landscape and business terminology. The case study's example was revenue: knowing that a database has revenue fields, and also knowing which of them is the true source of truth for a specific business context. Julian Wiffen of Matillion named this the company's next challenge and said Anthropic's models would be key to it.